**Questions and answers: can application code rely on `src/internal/qs` in anthropic-sdk-typescript?**

*I found query string code while browsing the anthropics/anthropic-sdk-typescript repository on GitHub. What is it?*

The code under `src/internal/qs` is a vendored version of neoqs, meaning that a copy of that project is stored in the SDK's repository. The neoqs project is on GitHub as PuruVJ/neoqs.

*Why does the directory's README also link to ljharb/qs?*

That link points to qs, a query string library, which is to say a library for the parameter portion of a URL after the question mark. The README explains that neoqs is a TypeScript rewrite of qs, so it names both projects: neoqs as the one that was vendored, and qs as the one that neoqs rewrote.

*Does the directory belong to the package's public API?*

It does not. A public API is the set of interfaces that a package offers for outside code to use, and the README in `src/internal` states that the modules in that directory fall outside it. The `qs` folder is one of the things kept under `src/internal`.

*Will the code stay the same from one release to the next?*

According to the `src/internal` README, these modules "will change between releases". The wording is "will", not "may". An application written against the vendored neoqs code in one release of the SDK would therefore depend on a module that the repository says is going to change.